**Tracing one memory tool exchange on Google Cloud**

Consider a coding agent that keeps a progress log with Claude's memory tool, which lets Claude store and retrieve files under `/memories` across conversations. The agent runs on Claude Models on Google Cloud.

1. **The platform.** The team has no need to settle whether its deployment is Anthropic managed or Google managed before using memory. Both variants support the tool through the Messages API, for all models.

2. **The API.** The agent uses the Messages API, the only API listed as supporting the memory tool, where it is marked Available for all models.

3. **The file operation.** The tool is client-side: Claude requests an operation, and the application's handler runs it against storage that the team controls.

4. **The reply.** The handler answers in a `tool_result` block. When a requested file is missing, it sets `is_error` to `true` and puts the message in `content`:

```json
{
  "type": "tool_result",
  "tool_use_id": "toolu_01C4D5E6F7G8H9I0J1K2L3M4",
  "content": "Error: The path /memories/notes.txt does not exist",
  "is_error": true
}
```

Step 3 explains the wording of the tool's zero data retention (ZDR) details, which describe client-side memory storage where the developer controls data retention. The files sit on the team's infrastructure, so the team, not the platform, sets how long they last. That control leaves one limit in place: ZDR eligibility is restricted for Covered Models.

The applicable endpoint for the memory tool's data handling status is `/v1/messages` with the `memory` tool. Those requests are HIPAA eligible, and they are ZDR eligible apart from the restrictions on Covered Models.